**Is a reasoning block with no text worth resending to Claude?**

Yes. A Claude API response may pair a tool call with a reasoning block whose text is `""`, and that block still goes back with its signature intact:

```json
{ "role": "assistant", "content": [
  { "type": "thinking", "thinking": "", "signature": "EqMBCkYICxIM..." },
  { "type": "tool_use", "id": "toolu_01CswdEQBMshySk6Y9DFKrfq",
    "name": "get_weather", "input": { "location": "Paris" } }
] }
```

Place this unmodified message after the user's original question. Follow it with a user message whose `tool_use_id` matches the call's `id`:

```json
{ "role": "user", "content": [
  { "type": "tool_result", "tool_use_id": "toolu_01CswdEQBMshySk6Y9DFKrfq",
    "content": "20°C, sunny" }
] }
```

Those three entries make up the `messages` array for returning a tool result with thinking.